# Decision guide: gVisor or a VM for a Claude Code or Agent SDK deployment

Both options give the agent stronger isolation from the host kernel than a standard container does. These questions help separate them.

**What are you defending against?** An agent misled by prompt injection (instructions hidden in content it reads) might run malicious code that tries kernel exploits. gVisor, which intercepts system calls in userspace, shrinks that attack surface: the code must defeat gVisor's implementation first and has only limited access to the real kernel. A VM gives the agent a separate kernel through CPU virtualization extensions, so a guest kernel vulnerability doesn't directly compromise the host.

**Is the VM simply safer?** Not automatically. How secure a VM is depends heavily on its hypervisor and device emulation code.

**What does the workload look like?** gVisor costs about 0% on CPU-bound computation and makes simple syscalls about 2× slower. File I/O intensive work with heavy open/close patterns can run up to 10-200× slower. For multi-tenant use or untrusted content, that price is often worth paying.

**How should traffic leave?** In the Firecracker microVM approach, the agent's VM has no external network interface. It talks over `vsock` (virtual sockets) to a proxy on the host, and that proxy enforces allowlists and injects credentials before forwarding anything.

**Are you deploying to a cloud?** The choice stays open, since cloud-native network controls combine with any of the isolation technologies: sandbox runtime, containers, gVisor or VMs. Run agent containers in a private subnet that has no internet gateway, and use firewall rules (AWS Security Groups or GCP VPC firewall) to block all egress except to your proxy.